# Code review: a Python cost estimator for web search on the Claude API

The function under review takes a Messages API response, parsed into a Python dictionary, from a request that used Claude's web search tool.

```python
def search_cost(response):
    count = 0
    for block in response["content"]:
        if block["type"] == "web_search_tool_result":
            count += len(block["content"])
    return count * 10 / 1000
```

**The rate is right.** Web search on the Claude API is $10 USD per 1,000 searches.

**The unit is wrong.** The loop counts results, but billing counts searches. One search is one use no matter how many results come back, so a search with eight results is overcharged eightfold here.

**Errors are mishandled.** When a search fails, `content` holds a single error object with `type` and `error_code`, and `len` returns the number of keys. The function would charge for it, although a search that ends in an error is not billed.

**Suggested change.** The response already reports its number of searches in `usage.server_tool_use.web_search_requests`. For a response that includes that field:

```python
def search_fee(response):
    searches = response["usage"]["server_tool_use"]["web_search_requests"]
    return searches * 10 / 1000
```

**The new name is deliberate.** This figure is only the per-search fee, which is added to standard token costs for search-generated content. Results are treated as input tokens during further searching in the same turn and again in subsequent turns, so a long conversation keeps paying for them. The caller should also record `input_tokens`, `output_tokens`, `cache_read_input_tokens` and `cache_creation_input_tokens` from the same `usage` object and price those separately.